An Okta administrator named Aisha gets a one-line request from the platform team: "Create an app so developers can log in to Claude Code." The form wants a callback address, and nobody has picked a server name yet.

The app is for the Claude apps gateway, a self-hosted service that signs Claude Code users in through the corporate identity provider (IdP). The hostname has to be decided first, because the redirect URI must match it. Once the team settles on one, Aisha creates a new OpenID Connect (OIDC) web application and sets its redirect URI in this form:

```text
https://claude-gateway.<your-domain>/oauth/callback
```

The host in that URI is the same value the team sets as `listen.public_url` in `gateway.yaml`. She then notes the `client_id` and `client_secret`, which go into the file's `oidc` block.